Start-to-start gap is the measurement for selecting a prompt cache TTL (time to live, the cache duration) on the Claude API. It runs from the beginning of one request to the beginning of the next, because the time spent generating a response counts against the TTL. Timing only the idle period after a response finishes would understate the gap. The choice between the default and 1-hour durations should rest on the distribution of these gaps, not on their average.